Naming a local copy after `f.filename` is the mistake to avoid when pulling output out of a Claude Managed Agents session, since that value is untrusted. Use the file's ID in the path, as in `session_files/${session.id}/${f.id}`, and keep the filename for a log line. The same ID goes to the beta TypeScript method that fetches the content, `client.beta.files.download`.

```typescript
import fs from "fs";

// f is a downloadable entry in files.data from client.beta.files.list
fs.mkdirSync(`session_files/${session.id}`, { recursive: true });
const outPath = `session_files/${session.id}/${f.id}`;
const resp = await client.beta.files.download(f.id);
fs.writeFileSync(outPath, Buffer.from(await resp.arrayBuffer()));
console.log(`Saved ${f.filename} to ${outPath}`);
```